The text editor tool, which lets Claude view, create and edit text files, is offered through the Messages API on seven platforms. They are the Claude API, Amazon Bedrock, Amazon Bedrock (bedrock-runtime), Claude Platform on AWS, Claude Models on Google Cloud (Anthropic managed), Claude Models on Google Cloud (Google managed) and Microsoft Foundry. The tool's status is stable on each of them.